Section 10.7 of a protocol drafted by the clinical-trial-protocol skill (Anthropic's anthropics/healthcare repository) lists several monitoring activities besides source data verification. Regulatory document review covers institutional review board (IRB) approval, informed consent forms (ICFs), the principal investigator's CV, training documentation and the delegation log. The monitor verifies signed consents and confirms eligibility for a sample of participants, and confirms that serious adverse events (SAEs) were reported to the sponsor and IRB within required timeframes. The remaining activities are verifying drug or device accountability records, identifying protocol deviations, and reviewing data completeness and quality.